Tomasz ships a desktop coding tool and wants to try a newer sandboxing engine on Windows. What worries him is a customer machine that cannot run it: will the library quietly switch engines?

The Anthropic Sandbox Runtime (srt) does not switch. Its cross-platform `filesystem` and `network` blocks apply on Windows too, and Windows-only settings live under `windows`. One of them, `windows.backend`, accepts `'mxc'` or `'srt-win'` and defaults to `'srt-win'`. To choose the experimental MXC backend, Tomasz writes:

```json
{ "windows": { "backend": "mxc" } }
```

When `'mxc'` cannot run the configuration on that host, `initialize()` throws a `WindowsSandboxError` with code `backend_unsupported`. Nothing falls back from one backend to the other. The caller decides what to try next, so Tomasz's tool has to catch that error and pick its own next step.